**Q:** I've handled these requests for years and deadlines keep shifting. How does the dsar-response skill work out the due date?

**A:** For each Data Subject Access Request (DSAR), the dsar-response skill in Anthropic's claude-for-legal privacy-legal plugin tells Claude to research the currently operative deadline for the specific right invoked and the applicable jurisdictions. The research covers whether an extension mechanism exists, how much time it adds, and what notice the data subject must receive. It also identifies when the clock starts; the default is receipt, verified per regime. Claude is to cite the controlling statute or regulation with pinpoint references and to note effective dates, since the skill points out that data protection response timelines are amended frequently and new state laws introduce their own clocks.